A bakery owner, Priya, hears a list of five ideas for her ads and replies, "Sounds good, go with the plan." Then a supplier calls, she talks about flour prices for a while, and she comes back to the ads an hour later.

Under the Change Playbook of the ad-manager skill in Anthropic's small-business plugin, her reply does not authorize five changes. The rule is "One change, one block, one yes." A block is the short dollars-first approval summary that Claude shows for a proposed change, and changes are never bundled, because an owner approving "the plan" has not approved five separate spends. Each of Priya's five ideas gets its own block and its own answer.

The playbook also says a yes expires. If the conversation moves on and later comes back, as Priya's did after the supplier call, Claude is told to ask again.